`openBlockers` is an optional field that version 0.3.353 of the Claude Agent SDK for TypeScript added to the TaskUpdate tool's `tool_use_result`. With agent teams on, it lists the IDs of unfinished tasks that block the task that the tool assigned or started. That version also added `tool_use_result` to the result of a subagent that another subagent started.